Someone maintaining a very large monorepo wants Claude Code to hold far more of the codebase at once, and wonders whether signing in through the company's Claude apps gateway rules that out. The gateway is a self-hosted service that relays Claude Code requests to a model provider.

It does not rule it out. The 1M token context window is available through the Claude apps gateway, and these models run with it by default: Fable models, Sonnet 5 and later, Haiku 5.5, and Opus 4.7 and later.

One version condition applies on the developer's side. For the Fable and Opus models, the 1M default requires Claude Code v2.1.287 or later on the developer machine. If this developer uses Opus 4.7 on an older Claude Code release, updating the local install is the step to take.